**A gateway tool you turned off is still enabled**

Nothing failed when the agent was saved, yet an AgentCore Gateway tool that was supposed to be off remains available. In the beta of Claude Managed Agents on Amazon Bedrock, a mismatched tool name can cause this silently. The same mistake can let a call skip its intended approval when the policy is `auto` or `always_allow`. Since a change to the gateway's targets or tools calls for a fresh check each time, verify the names in the MCP toolset's `configs` (`Configs` in C# and Go).